**First-week notes for an engineer joining a Claude project on Google Cloud**

Our document-summarization service runs on Claude Models on Google Cloud (Anthropic managed). That is the Claude API operated by Anthropic, with Google Cloud handling access and billing. Three topics come up in a new engineer's first changes.

**Sizing prompts.** When deciding how much text fits in a request, use the model's context window as listed for the Claude API. This offering has no separate sizes, and each model's window matches its Claude API value.

**Rolling out more traffic.** Rate limits aren't the only throughput constraint. Ramp limits also apply, and they restrict the speed at which our Anthropic organization's token usage on a model can grow. Before switching a large backlog onto a model, check the planned rate of increase in addition to the peak.

**Restricting spend on an experiment.** Pick the limit by asking whose spend should be held down:

- To restrict everything in the organization, set **Monthly spend limit**.
- To restrict one workspace, set a workspace limit. The Default Workspace can't have one.
- To restrict one team, give it a separate Google Cloud project and limit the Anthropic organization belonging to that project.

These limits are set in the Claude Console at `platform.claude.com/spending/spend-limits`. The Console asks for a recipient for spend limit emails if none exists yet, because a limit needs at least one.